When titles or labels are clipped at a chart's edges, passing `bbox_inches='tight'` to `plt.savefig()` is the remedy. Excess white space is handled by running `plt.tight_layout()` ahead of the save, and a low-resolution, pixelated look by making sure the save call has `dpi=300`. All three remedies are listed among the common chart generation issues in Task 4 of Anthropic's initiating-coverage skill, in the `anthropics/financial-services` repository.

```python
plt.tight_layout()
plt.savefig('chart_01_stock_price_performance.png', bbox_inches='tight', dpi=300)
```